**What should I get right when setting up Claude Platform workspaces?**

*I've been handed admin duties for our Claude API organization and I'm about to create a batch of workspaces. Any checklist from people who've done it?*

Five practices cover it:

1. Plan the structure before creating anything, thinking through billing, access control and usage tracking needs.
2. Pick names that reveal purpose, such as "Production - Customer Chatbot" or "Dev - Internal Tools".
3. Configure spend and rate limits, which prevent unexpected costs and keep resource distribution fair.
4. Review workspace membership periodically so that only appropriate users have access.
5. Monitor workspace-level consumption with the Usage and Cost Analytics API.

On the third point, a workspace with no limits set simply matches the organization's limits.